**Q: Isn't `ant` just a login helper? I authenticate to the Claude API with a key, so I figured I could run the Agent Skills quickstart's CLI examples without installing it.**

That won't work. An API key takes care of authentication, but the CLI examples in the Agent Skills quickstart run through the `ant` CLI, so the tool has to be installed whichever way you authenticate. On macOS, Linux or WSL, this installs it:

```bash
curl -fsSL https://platform.claude.com/install/ant.sh | sh
```

Once it's installed, your key setup carries over. The CLI reads the `ANTHROPIC_API_KEY` environment variable automatically, the same way the Claude SDK does, so one export serves both in the current shell session:

```bash
export ANTHROPIC_API_KEY="sk-ant-..."
```